A computer science lecturer is preparing a class on protocol design. A student asks why the maintainers of the Model Context Protocol (MCP) would retire features that already work, and she wants a real case with stated reasons.

SEP-2577, a Final MCP proposal created on 2026-04-14, supplies one. It stated that the MCP specification aims to remain minimal and focused, and it gave three criteria that make a feature a candidate for removal: low adoption, overlap with existing alternatives, or an implementation burden out of proportion to its value. Keeping such features in the core increases the burden for every client and server, slows the protocol's evolution and makes the specification harder to learn.

She can have students apply the criteria to the three features SEP-2577 deprecated: Roots (directory guidance for servers), Sampling (server-requested LLM completions) and Logging (log messages to clients).